Before trusting a new cron schedule in Claude Managed Agents (beta header `managed-agents-2026-04-01`), it helps to watch one session execute on demand. A scheduled deployment can be held in the paused state so that cron fires nothing, then triggered by hand, since pausing does not block manual runs. Such a trial is easy to spot afterward: its deployment run record reads `"manual"` in `trigger_context.type`, where a cron firing reads `"schedule"`. The Python SDK method that starts the session right away is `client.beta.deployments.run`.

```python
client.beta.deployments.pause(deployment.id)
client.beta.deployments.run(deployment.id)  # allowed while paused
```